Reading an undocumented system and explaining it, writing the tests that are missing, making a targeted change with confidence, and scaffolding a new service from end to end are all multi-step engineering jobs. Anthropic characterizes them as work that normally takes a sprint. Its claim, made to state and local government teams in a webinar description, is that these jobs can be handled by Claude Code, the company's agentic coding tool that runs in a developer's terminal.